# Code review: a Bash download script for the Claude Compliance API

The script under review fetches file content from the Claude Compliance API with curl.

```bash
# TODO: find a different endpoint for project_file ids
curl https://api.anthropic.com/v1/compliance/apps/chats/files/$CLAUDE_FILE_ID/content \
    -H 'anthropic-version: 2026-10-21' \
    -H "Authorization: Bearer $ANTHROPIC_COMPLIANCE_API_KEY"
```

**Comment on the TODO.** Please delete it, because a different endpoint isn't needed. When a project's attachments endpoint returns a `project_file`, its content is downloaded through this same route, `GET /v1/compliance/apps/chats/files/{claude_file_id}/content`. The word `chats` in the path makes it look narrower than it is. Put the id of the `project_file` into `CLAUDE_FILE_ID` and run the command unchanged.

**Comment on the URL.** The variable sits in the right place. `claude_file_id` is the only path parameter, and it expects the tagged ID as a string, for example `claude_file_abc123`. Pass the whole ID, including the `claude_file_` part in that example.

**Comment on the headers.** The author asked whether `x-api-key` had been forgotten. The "Download file content" endpoint lists `anthropic-version` as a string and `x-api-key` as an optional string, so the absence of `x-api-key` is acceptable. This command supplies the Compliance API key as a bearer token through `Authorization: Bearer $ANTHROPIC_COMPLIANCE_API_KEY`. Keep `anthropic-version: 2026-10-21` as written, since `anthropic-version` is the header that is not marked optional.

**Verdict.** Approved once the TODO is removed and `project_file` ids are sent through the existing command.